**Q: For the Zoom transcription bot example, I assumed the AssemblyAI key gets appended to the URL as a query parameter. Correct?**

It goes in a header instead. In Step 6 of the Zoom plugin's Linux transcription bot guide (anthropics/knowledge-work-plugins), the example `AssemblyAIClient` class passes the API key in the `Authorization` header when its `connect()` method opens the WebSocket. The address is `wss://api.assemblyai.com/v2/realtime/ws?sample_rate=32000`, and its only query parameter is the sample rate.

```cpp
ws.connect("wss://api.assemblyai.com/v2/realtime/ws?sample_rate=32000", {
    {"Authorization", api_key}
});
```

In this code `ws` is a `WebSocketClient` member of the class, and `api_key` is a `std::string` member. The value 32000 matches the sample rate that the guide calls typical for Zoom raw audio.